Missing ID, wrong creator, or a creation time that comes too early: each of these ends the attempt to claim an existing plugin as the result of your failed create. After you resend Create a plugin to Claude Platform's Plugins API and hit a name conflict, adoption needs a `details.plugin_id`, a plugin that is yours, and a `created_at` not before your first try. If any one is lacking, the response is a regular `plugin_name_taken` error and is handled as such.